**Confirmation runs after trimming an eval**

Confirmation runs are the two passes over the full input set that remain after an eval of a Claude app has been trimmed to its top K cases. One pass scores the baseline, and the other scores the winning variant at the end. Every iteration round uses only the K retained cases. Because the subset and the full set are different populations, a K-case score must never be compared with a full-set score.